A threat researcher choosing between two models for tracing scam websites sees that one costs roughly double per run and assumes it is the expensive option. A test described in Anthropic's case study on Doppel, the social engineering defense platform, shows why that assumption can fail. From October 5 to 14, 2026, Doppel ran Claude Opus and Claude Sonnet on the same stream of alerts in a deep-pivoting test. Pivoting means following something unique to an attacker, such as a phone number or a dedicated server, to related sites. Doppel found that each Opus run cost about twice as much as a Sonnet run but turned up about three times as many distinct domains. Measured by what it found, each Opus domain cost about 30% less. Doppel got that answer by giving both models identical alerts and counting domains.